**Q: Theme examples plugin: how do I browse the themes? Keyboard only here.**

Two commands in Anthropic's Theme examples plugin for the Claude Code desktop window do this:

```
/custom-theme
/custom-theme list
```

The first shows a card with every theme and a preview button. The second names all twenty themes. Both group the themes under the kind of window, light or dark, that each is made for.

The card has a known limit for keyboard users. With the keyboard alone, Escape does not put it away. Its close button does, and so does choosing a theme on it. Closing the card does not return focus to the prompt field.